**Our team runs Claude Code in a data-residency workspace. Am I right that the cost it displays now accounts for the extra charge on US-only inference?**

Yes, starting with version 2.1.239. That release of Claude Code, Anthropic's agentic coding tool, changed its cost estimates to include the 1.1× US-only-inference premium for data-residency workspaces. Three places are affected: the `/cost` command, the status line, and the `--max-budget-usd` flag. All three work from an estimate that has the 1.1× multiplier built in, so there is no need to add the premium to those figures by hand. The change is specific to data-residency workspaces.